Two colleagues building a comic book lettering tool disagree over a whiteboard. One thinks a single switch decides both where Claude does its thinking and where their data sits afterward. The other suspects these are separate questions.

The second colleague is right. Data residency on Claude Platform consists of two independent settings. Inference geo determines where model inference runs. It works per request, through the `inference_geo` parameter on Claude 4.6 and later models, or through a default set for the workspace. Workspace geo determines where data is stored at rest and where endpoint processing, such as image transcoding and code execution, takes place. That one is configured for the workspace in the Claude Console.

Because the two are independent, sending `inference_geo: "us"` with a lettering request says nothing about storage, and the workspace geo says nothing about where the model ran.